Aisha operates the telemetry endpoint for a media company and wants it to accept data from Claude Code only when a request carries a token. So far, requests from developers' terminals arrive with none.

The relevant Enterprise Admin Console field is **Collector authentication**. When it is set to **Reuse the inference credential** and the organization uses in-app Workforce Identity or Entra ID sign-in, Claude Code 2.1.345 and later sends the developer's Google Cloud or Azure access token to the OpenTelemetry collector. In-app sign-in means that Claude Code itself signs the developer in to the cloud provider.

While developers use their own credentials, the collector gets no token. That happens, for instance, when the sign-in flow is `broker` and the admin hasn't allowed browser sign-in in place of the broker. Aisha should check that case and the developers' Claude Code versions.